Worried that a run's record would vanish once the work finished, the maker of a tabletop-campaign generator wrote code that hurriedly copies each transcript into her own database. Her agent runs on Claude Managed Agents (beta, header `managed-agents-2026-04-01`) with skills, the reusable, filesystem-based resources that hold her world-building rules.

The hurry is unnecessary. Managed Agents sessions are stateful resources, and their transcripts persist until the developer deletes them. A transcript from last week's campaign remains in place unless she removes it, and clearing out throwaway test runs is likewise her own step to take.

Skills in Claude Managed Agents are not eligible for zero data retention (ZDR). There is one exception: self-hosted Managed Agents under Legacy ZDR.